A channel in Claude Code is an MCP (Model Context Protocol) server that pushes events into a running Claude Code session. The events can be webhooks, alerts or chat messages, and delivering them into the session lets Claude react to things that happen outside the terminal. Channels are in research preview. Team and Enterprise organizations must explicitly enable them before they can be used.